**We built an "edit message" button into our chat product, so users can fix a typo from three turns ago. We replay the full history to Claude Sonnet 5.6, including the reasoning it returned. Any risk there?**

Yes. Changing an earlier turn can cause a 400 error when the request also sends thinking blocks back to the Claude API. Thinking blocks are the reasoning content you are replaying. The behavior falls under a topic called preserved thinking, which is part of the reference material for Claude Sonnet 5.6 (`claude-sonnet-5-6`). Adaptive thinking is always on for this model, so the topic is relevant to your multi-turn design.

Before shipping the edit button, read https://platform.claude.com/docs/en/build-with-claude/preserved-thinking, which explains why such edits can be rejected.